Priya designs onboarding screens for a fintech app and has a new idea she wants five customers to try this week. Her usual method is to link static mockups by hand, which takes most of a day, and the screens drift from what the product really looks like.

Claude Cowork fits this job. It can build a clickable HTML prototype from her team's real design system component library, so participants click through screens made of the actual components. Claude Academy lists this as a design use case of about 15 minutes, aimed at early concept testing. Priya puts the flow description, the component library export, the design tokens and sample content in one folder, points Cowork at it, and asks for a clickable HTML prototype that uses only components from the library. She then opens the result in a browser.